**State of the SDK thread helper after a partial stream**

The SDK thread helper for Claude's message threads (beta) keeps two things from a stream that drops mid-response: the finished blocks and whatever text arrived. Its next turn is a new create request with the full conversation. If the kept part ends in tool calls, your next message should answer them. The exception is a request with a strict tool or a JSON output format. Those calls must not be run. Start a new thread that omits the response and ends with your last message.